**I normally put the SAN in the CSR and sign with `-copy_extensions`. Is that how the MCP tunnel server certificate is done?**

The commands for a manually provisioned MCP tunnel on Claude Platform (research preview) use `-extfile` instead. `-copy_extensions` exists only in OpenSSL 3.0 and later, while `-extfile` also works on OpenSSL 1.1.x. With `TUNNEL_DOMAIN` exported, your CA in `data/`, and the SAN plus other extensions saved in `data/tls.ext`, create an RSA 2048 CSR and sign it:

```bash
openssl req -newkey rsa:2048 -nodes \
  -keyout data/tls.key -out /tmp/server.csr \
  -subj "/CN=${TUNNEL_DOMAIN}"
openssl x509 -req -in /tmp/server.csr \
  -CA data/ca.crt -CAkey data/ca.key -CAcreateserial \
  -out data/tls.crt -days 90 \
  -extfile data/tls.ext
```

The signed certificate lands in `data/tls.crt` and is valid for 90 days.